Robustness is topic 4 of the nine-topic validation dossier in the binder-gauntlet skill, part of the anthropics/life-sciences repository. It covers four things about designed protein binders. Pose persistence is how well interface contacts and the pose hold across seeds and predictors. Self-association is tested by co-folding two copies of a binder. Refold-alone means folding the binder without its target. Binding-dead mutants, reported for the lead designs, are 2–3-residue hotspot knockouts or charge reversals at the designed interface.